A Claude Desktop configuration template is a list of the settings that a device management tool can set for the app. It contains no values. The template suits administrators who type values into their management console or profile editor and do not build a configuration inside Claude Desktop. In that respect it differs from an exported profile, which carries the configuration authored in the app.